**How to bring organization resources under the Anthropic Terraform provider**

Suppose a team already manages its infrastructure with Terraform and wants to handle its Claude Platform workspaces and service accounts the same way. The Anthropic Terraform provider, in beta since the announcement of Dec 3, 2026, is Anthropic's official provider for managing Claude Platform resources as code.

1. **Confirm that the resources are covered.** Workspaces and service accounts are both among the provider's organization resources. The same group includes the issuers and rules of Workload Identity Federation.

2. **Install the provider.** It comes from the Terraform Registry, and it is identified by this source value:

   ```
   source = "anthropics/anthropic"
   ```

3. **Read the source code when needed.** The code of the provider is available in its GitHub repository.

4. **Use the existing change process.** Anthropic states that changes to Claude Platform resources take the same review, plan, and apply steps as the rest of a team's infrastructure. A change to a workspace is reviewed, planned and applied just as the team's other infrastructure changes are.

5. **Allow for changes in the beta.** Anthropic warns that "Resource types and arguments can change during the beta." The resource types and arguments that the team writes for its workspaces and service accounts may therefore differ later in the beta period.